**`render()` and differently shaped run directories**

`render()` is the full hill-climb viewer's entry point for results that do not follow the standard layout used by `/claude-api hillclimb`. A run directory of another shape takes a small adapter, written according to the claude-api skill's report schema and handed to `render()` directly. Such an adapter typically runs to a few dozen lines. This route is a feature of the full viewer, `build-report.mjs`, and not of the lite builder.